**I figured the more comments the better in a teaching notebook, so I described what each line does. Is that what the Claude Cookbooks reviewers want?**

It isn't. The cookbook-audit skill in Anthropic's claude-cookbooks repository counts comments that explain "what" the code does as an anti-pattern, because code should be self-documenting. Over-explaining obvious code is flagged as well. The other two code presentation anti-patterns concern missing prose: code blocks with no explanatory text before them, and no explanation of what was learned after the code runs. The skill's preferred pattern puts context before the code and insights after it, and keeps comments for explaining "why".